**How to build page 1 of an earnings-preview-single report**

These steps follow the instructions that the earnings-preview-single skill, part of the S&P Global plugin in anthropics/financial-services, gives Claude for the cover and thesis page of its HTML earnings preview.

1. Place the AI disclaimer immediately before the cover header, as a centered yellow banner:

```html
<div class="ai-disclaimer">Analysis is AI-generated — please confirm all outputs</div>
```

This is the first of exactly three required placements. The same text goes in a yellow banner inside the page-footer div, using `class="footer-disclaimer"`, and again as the first line of the appendix, ahead of its table. Without the disclaimer the report is incomplete.

2. Write the header in the order Company name (TICKER) | Industry | Report date.

3. Give the report a thematic title tied to the quarter. The skill's sample is "Walmart Inc. (WMT) Q4 FY2026 Earnings Preview: Holiday Harvest — Can Furner's First Print Confirm the $1T Thesis?" A "print" is the company's earnings release.

4. Draft the executive thesis in no more than 2-3 short paragraphs with bullets. Spend 1-2 sentences on what to expect from the print. Then add 4-6 bullets covering the report's own EPS (earnings per share) estimate against consensus, guidance expectations, key metrics to watch, what would move the stock and the key debates. The skill wants this direct and opinionated: "take a view, don't hedge everything".

5. Support the thesis with management quotes from the most recent earnings call. Each quote goes where it backs up a thesis point and is formatted as an indented blockquote. A separate heading for quotes is not allowed.